**A skeptical advisor asks where the answers come from**

A veteran planner is told that his firm is adding an estate tool to Claude. He has two doubts. He does not want to learn a special query syntax, and he has no use for generic estate-planning advice that ignores what a particular family actually signed.

Wealth.com's listing in the Claude marketplace speaks to both. It describes the plugin as "built for the advisor workflow." Advisors put their questions in plain language, so the planner can phrase a request the way he would to a colleague. The answers, Wealth.com says, are grounded in the clients' actual documents and estate data.

The listing also states where this happens: all of it takes place within the firm's authenticated Wealth.com access.